# Code review: sending the fast mode beta header by model

A pull request removes the `fast-mode-2026-02-01` beta header from every fast mode request in a service that calls three Claude Opus models on the Claude API. The author's helper now looks like this in Python:

```python
def fast_mode_betas(model_name):
    return []
```

**Reviewer comment 1: correct for one model only.** On October 15, 2026, fast mode left research preview for Claude Opus 5.5. Requests to that model no longer require the header, and nobody has to request access any more. Claude Opus 5 and Claude Opus 4.8 are different: their fast mode is still in research preview, and fast mode requests to them must keep carrying `fast-mode-2026-02-01`. The helper should branch. The names below are this service's own labels, not API model IDs.

```python
STILL_IN_PREVIEW = {"Claude Opus 5", "Claude Opus 4.8"}

def fast_mode_betas(model_name):
    if model_name in STILL_IN_PREVIEW:
        return ["fast-mode-2026-02-01"]
    return []
```

**Reviewer comment 2: leaving the header in place is also valid.** Claude Opus 5.5 requests that still send the header keep working. If the team prefers a single code path for these three models, it can go on sending the header to all of them.

**Reviewer comment 3: rate limits.** Claude Opus 5.5 now comes with a default fast mode rate limit in the Start, Build, and Scale usage tiers. The runbook step that tells engineers to request fast mode access for Claude Opus 5.5 can be deleted.

**Reviewer comment 4: the Foundry path.** The service also calls Claude in Microsoft Foundry. Since the same date, fast mode for Claude Opus 5.5 is available there for deployments hosted on Azure, so confirm where the deployment is hosted before turning it on.